**Where a mod's added context ends up**

Dmitri maintains a Claude Code mod that adds the current sprint notes whenever a teammate sends a prompt. His README tells the team that the notes reach Claude as a system message, and after an upgrade a colleague asks whether that is still true.

It depends on the version. The mod attaches its notes at `prompt.submit`, and Claude Code 2.1.318 (November 4, 2026) changed how such attachments are delivered. From that release, whatever a mod attaches at `prompt.submit` stays in the user's turn rather than going out as a system message.

For anyone on 2.1.318 or later, Dmitri's README is out of date: the sprint notes travel in the same turn as the teammate's prompt. He should correct the description and reread the attached text with that placement in mind. Teammates can run `claude --version` to see which version they have.